Wanting a deployment that he can forget about, a developer at a golf tee-time booking company compares the ways to secure Claude's link to the reservations service. He is hunting for the one with no dates to remember.

MCP tunnels in Claude Enterprise have no such option. There are three: setup token, your own CA (certificate authority) and your own server certificate. Under every one of them, you replace the CA in time.

What varies is the server certificate for the proxy of the tunnel stack, the software that you deploy. With a setup token or your own CA, the stack's setup component issues and renews that certificate. Renewing it is a different job from replacing the CA, which stays with you even when the setup component created the CA. He can pick the option that suits his cluster, then track the expiry dates and assign the CA replacement to someone.